**How to turn on Claude Ship**

These steps apply to organizations on a Team or Enterprise plan. Claude Ship consists of three agents for GitHub pull requests: Code Review, which is generally available, and PR Steward and Claude Approvals, which are in public beta.

**Before you start.** You need an Owner role or the Claude Ship Admin permission. Open **Organization settings > Claude Ship** at claude.ai/admin-settings/claude-ship. Teams that already use Code Review will find that its settings moved to this page.

Pick one repository, and turn on a single agent at a time in the following order.

1. **Set up Code Review.** This agent comments on problems that it finds in a pull request.
2. **Set up PR Steward.** This agent works on review feedback and failing checks. At first, set the repository to **Manual (@claude steward)**. Until you set a spend limit for PR Steward, it has none of its own.
3. **Set up Claude Approvals.** This agent checks pull requests against an approval policy that you write, and a policy file in the repository is what starts it. Begin in observe mode, in which the **Claude Approvals** check reports what your policy would decide.

**Costs to expect in steps 2 and 3.** Observe mode is billed even though it is the recommended starting point, and PR Steward runs without its own spend limit unless you have configured one. Each agent is billed on token usage through the organization's usage credits, separately from the plan's included usage.